`partial_key_hint` is a field in the example response of the Claude API's beta Update API Key endpoint, `POST /v1/organizations/api_keys/{api_key_id}`. It shows a shortened form of the API key: the opening characters, an ellipsis, and the last characters. In that example it is the only form in which the key itself appears:

```json
"partial_key_hint": "sk-ant-api03-R2D...igAA"
```